**My coworker and I run the same Claude Code mod. My Code tab has styled bubbles and a serif font, but hers doesn't match. Could her settings be the reason?**

Yes, accessibility settings override a mod's message style in the Claude Desktop app. The message style is the `style` object that a mod passes to `$.theme.set` to set bubbles, font, and text size.

With higher contrast turned on, either in the app or in the operating system, messages show without the style. With an accessibility font such as OpenDyslexic, messages keep that font instead of the one the mod sets.

To see the whole style, she can turn these settings off. Also confirm that her Code tab runs Claude Code v2.1.329 or later, which message styles require.